MEDIUM-HIGH on at least one axis of the chosen optimization function is the bar a project must clear after its impact is scored on two axes. Reaching it on both is not required, but missing it on both means returning to Skill 1 (ideation) to find an angle with higher impact. The bar is set by the checkpoint that ends Phase 4 (Impact Assessment, Skill 3) in the Skill 9 workflow of the scientific-problem-selection skill in Anthropic's Bio-Research plugin.